**Q: I assumed each Zoom Video SDK Windows sample sets up the SDK in its own way, depending on whether it handles video, audio or sharing. Is that so?**

No. The samples reference in the Zoom plugin for Claude states that all of the Windows samples share one initialization pattern:

```cpp
// Initialize SDK
IZoomVideoSDK* sdk = CreateZoomVideoSDKObj();
ZoomVideoSDKInitParams params;
params.domain = L"https://zoom.us";
params.videoRawDataMemoryMode = ZoomVideoSDKRawDataMemoryModeHeap;
sdk->initialize(params);
```

The code first creates the SDK object with `CreateZoomVideoSDKObj()`. It then fills a `ZoomVideoSDKInitParams` value with two settings: the domain, set to the wide string `L"https://zoom.us"`, and the video raw data memory mode, set to `ZoomVideoSDKRawDataMemoryModeHeap`. Passing those parameters to `sdk->initialize(params)` completes the setup.